Claude for iOS is installed through the App Store on the iOS device that will run it. The user opens the App Store and searches for "Claude by Anthropic", which brings up the app's listing. Selecting "Get" on that listing starts the download of the Claude app onto the device.